The usage balance of a Claude organization matters from the first day of a Claude Tag rollout on a Team plan. Claude Tag, which is Claude working in the team's Slack channels, won't answer in channels until that balance is funded. A funded usage balance is therefore one of the things a Team plan organization needs before it starts setup.